**Tool definitions as part of the conversation record**

Preserved thinking on the Claude API lets a model reuse reasoning from earlier turns. Each `thinking` block carries a `signature` that records the conversation it was produced in. When the block is replayed to a model that runs the prefix check, such as Claude Fable 5.1, the API verifies that the conversation before the block is unchanged. The tool list takes part in that verification.

A tool is compared as its full definition, which has three parts: the name, the description and the `input_schema`. The description counts as much as the schema does. Suppose a weather tool's description says "Returns the forecast" at turn 1 and "Returns the daily forecast" at turn 8. That one added word invalidates every thinking block minted before turn 8, and the break is reported as `prefix_binding_mismatch` with `pattern=tool_schema_changed`.

Two patterns cover tool breaks. `tool_schema_changed` marks an edit to the description or schema of a tool that already existed. `tool_set_changed` marks a plain tool being added or removed. The consequence is identical in both cases: thinking produced before the change is no longer valid.

Two kinds of variation fall outside the comparison. The first is order. A request may list the same definitions in a different sequence than the previous request did, and the earlier thinking survives. The second is a tool declared with `defer_loading: true`, which the comparison ignores while nothing refers to it. This exemption is temporary, because it ends as soon as something references the tool.